**Q: A Claude Tag token keeps failing the checks I wrote for Managed Agents grants. Bug in my code?**

That failure is expected. Workload authorization grants (beta, by request) are the JWTs that Anthropic sends on behalf of agents in Claude Managed Agents, and their format is based on the [Workload Authorization Grant draft specification](https://datatracker.ietf.org/doc/draft-carleton-workload-authz-grant/). Claude Tag issues tokens in a different format, and those tokens don't pass the Managed Agents checks even when your validator is correct. To accept them, follow [Connect an authorization server](https://claude.com/docs/claude-tag/admins/federated-access/authorization-server) in the Claude Tag federated-access documentation. The grant checks cover Claude Managed Agents only.